When a Claude Fable 5.2 agent gives up at a locked file or an empty result, the fix belongs in the system prompt. The model needs to be told to diagnose such obstacles first, along with errors, timeouts and failing tools, and then to get past them by retrying after a wait, correcting the request, or switching to a different tool or source. It should also keep going on work that needs no reply from the user. Anthropic collects these instructions under the heading "Finishing work" and offers them as a starting point for further adaptation.